**Briefing: the Sourcegraph connector for Claude**

Sourcegraph has a connector listed in the Claude marketplace on claude.com. It connects Claude to Sourcegraph's code intelligence APIs, and the listing sums up its purpose in one line: "Give Claude full enterprise-scale codebase context." The listing page carries an "Add to Claude" link.

*What the listing says it enables.* Four capabilities are named:

1. semantic code search
2. symbol lookup
3. file retrieval
4. repository navigation

According to the listing, these work across an entire codebase, and that scope includes private setups and multi-repo setups, meaning code spread over more than one repository.

*The tools.* The Sourcegraph connector gives Claude 13 tools. Sorting them by the pattern of their names makes the set easier to remember.

- Four names end in `_search`: `commit_search`, `diff_search`, `keyword_search` and `nls_search`.
- Two names begin with `deepsearch`: `deepsearch` itself and `deepsearch_read`.
- Two names begin with `list_`: `list_files` and `list_repos`.
- Five names fit none of those patterns: `compare_revisions`, `find_references`, `get_contributor_repos`, `go_to_definition` and `read_file`.

Four, two, two and five add up to the full count of 13. This grouping is only a memory aid based on spelling, since the marketplace listing presents the tools as a single alphabetical list that starts at `commit_search` and ends at `read_file`.